# Decision guide: where can you still use Claude Haiku 4.5?

Anthropic removed Claude Haiku 4.5 from part of its product line on October 29, 2026. Whether you can still use the model depends on the product you work in and, for the Claude apps, on your plan.

| Where you work | Haiku 4.5 after October 29, 2026 |
|---|---|
| Chat, Claude Cowork, or Claude Design on Free, Pro, or Max | Removed from the model selector |
| Claude Desktop or Claude Mobile on Free, Pro, or Max | Removed from the model selector |
| Team and Enterprise plans | Still available |
| Claude Code | Still available |
| Claude Platform (API) | Still available |

**If you use Claude Code,** the removal did not affect you there, and Haiku 4.5 remains available.

**If you build an application on the API,** Claude Platform was outside the scope of the change. Haiku 4.5 is still offered there.

**If your organization is on a Team or Enterprise plan,** Haiku 4.5 continues to be available, because those plans were not part of the removal.

**If you are on Free, Pro, or Max and work in chat, Claude Cowork, or Claude Design,** Haiku 4.5 is gone from the model selector, the control where you choose which model responds. Claude Haiku 5.5 replaced it, and the same holds whether you use Claude Desktop or Claude Mobile.